**Q: I need JSON-only answers from the Claude API. I assumed I'd have to give up thinking, or the reasoning would end up mixed into my JSON. Is that right?**

That assumption is mistaken: `output_config.format`, the request field that sets the output format, works with thinking. You can send it in the same request as the `thinking` field.

The two parts of the response stay separate. The text block holds only the JSON. Because that block has no room for working notes, thinking is where Claude works out the answer. Your code reads the JSON from the text block, without reasoning text to strip out. Leave room for both parts when you set `max_tokens`, since that limit covers thinking and text together.